**Which cost endpoint to choose for a new integration**

A developer starting a fresh integration that reads organization cost data from the Claude API should use the Usage and Cost Analytics API, whose cost endpoint is:

```
GET /v1/organizations/analytics/cost
```

The path is easy to confuse with a similar one ending in `cost_report`. That longer path, `GET /v1/organizations/analytics/cost_report` (Get Cost Over Time), is one of the legacy Claude Enterprise usage and cost reports, and the shorter `cost` path is the one recommended in its place for new work.